An application using Anthropic-run tools in the Claude API needs two handlers for work that comes back early. The first covers a loop that reached its iteration cap while Claude was still going, and it sends the conversation again, paused response included. The second covers a parallel group containing both a server tool call and a client tool call, and it runs the client tool and submits the results so the server tool can execute. The first case arrives as `stop_reason: "pause_turn"`, the second as `stop_reason: "tool_use"`.